# Timeline of a Zoom RTMS Bot Session

An RTMS (Real-Time Media Streams) bot reads a Zoom meeting's media streams without joining as a visible participant. The RTMS bot guide in the partner-built Zoom plugin, part of Anthropic's anthropics/knowledge-work-plugins repository, divides a session into six steps.

**Step 1: Trigger RTMS.** Streaming begins either with the REST API call `POST /meetings/{meetingId}/rtms` or with a manual start from the Zoom client. Because the manual route exists, the API call is optional.

**Step 2: Wait for the webhook.** Zoom sends the `meeting.rtms_started` webhook, which delivers the signaling and media WebSocket URLs. No polling fallback exists, so a missing webhook means RTMS is unavailable.

**Step 3: Connect the signaling WebSocket.** The bot performs an HMAC handshake: it produces an HMAC-SHA256 signature, sends the handshake message, and gets back a session confirmation.

**Step 4: Connect the media WebSocket.** Subscriptions to audio, video, transcription, share and chat are made on this socket, and the bot sends keep-alive pings.

**Step 5: Process media data.** The bot handles the streams it subscribed to.

**Step 6: Monitor the connection mid-stream.** When the bot detects that a WebSocket has closed, it retries with exponential backoff, meaning each wait is longer than the last: 2s, 4s, 8s and so on. The starting delay defaults to 2 seconds (`reconnect_base_delay_ms: 2000`). Retrying ends once the maximum number of reconnection attempts is reached, and that maximum defaults to 3 (`reconnect_max_attempts: 3`).